A team lead is told to cut process so that projects finish sooner. Some steps look like habit, while others clearly serve a purpose, and he is unsure which he can touch.

Boris Cherny put a similar idea to DoorDash co-founder Andy Fang in an "Office Hours with Boris Cherny" conversation: less process, fewer design docs, fewer reviews. Fang described it as streamlining or reimagining process, for example by working directly in prototypes and having designers work directly in the code.

He added a caution. Some process is there for important reasons, such as compliance-related things that may need to go on. For those steps, Fang suggested asking the team a question: if the timeline is to shrink by 3x, how can agents automate a lot of the process or make it faster?